A CI job that shows reviewers the planned changes to Claude API resources on each pull request is one example of automation. Its step can be a single line:

```bash
ant apply --dry-run .
```

The plan is informational only: nothing is applied, and the exit code is 0 even when the plan is blocked. This `apply` command needs version 1.30.0 or later of the tool behind it, which works in scripts, in automation, and from Claude Code. That tool is the `ant` CLI.